Keeping Slack channel members from changing a channel's instructions, its default model and its **How Claude participates** setting takes an explicit **Block**. Leaving every level on **Inherit**, which defers to the parent scope, isn't a restriction, because an all-inheriting chain ends up as **Allow**, and members can then edit channel instructions from the **Configure** link. These three values belong to the **Channel member edits** setting in Claude Tag.